**I think I found a bug: entries loaded from the Agent SDK's Postgres session store come back with their JSON keys in a different order than I wrote them. Will this corrupt my sessions?**

No, that behavior is allowed. The reference `PostgresSessionStore` for the Claude Agent SDK for TypeScript stores each transcript entry in a `jsonb` column, and `jsonb` reorders object keys on read-back. The `SessionStore` contract requires `load()` to return entries that are deep-equal to what was appended, not byte-equal, and the SDK never byte-compares entries. Avoid byte comparisons in your own code as well. If you do need byte-stable storage, change the column type to `json`, which preserves the text as-is, or to `text`. The adapter is reference code to copy and adapt, not maintained for production.